**Recovering from `API Error: 500 Internal server error`**

`API Error: 500 Internal server error` in Claude Code calls for a short sequence of steps. Check status.claude.com, or the provider status page named in the message, for active incidents. Wait a minute and send the message again. Because your original message is still in the conversation, typing `try again` is enough after a long prompt. If the error persists and no incident is posted, run `/feedback` so Anthropic can investigate with your request details.